**Reading blue, black and green cells**

A green cell in a financial model built under this colour scheme links to another sheet or file. A black cell contains a formula, and a blue one holds a hardcoded input, a value typed in rather than calculated. The three-colour rule mirrors the `audit-xls` skill, and it is one of the conventions that Claude is told to follow by xlsx-author, a skill in the earnings-reviewer plugin of Anthropic's financial-services GitHub repository.